**Q: We usually wrap third-party APIs in our own layer for retries and tracing. How much of that comes built in with Anthropic's client SDKs for the Claude API?**

Both retries and tracing are already there. Every Anthropic client SDK has built-in support for four things: streaming, retries, error handling, and OpenTelemetry tracing. Each SDK also provides type safety and interfaces that are idiomatic for its language. For example, the Go SDK uses context-based cancellation and functional options, while the Java SDK uses the builder pattern with `CompletableFuture` async. The built-in support applies across all the client SDK languages: Python, TypeScript, C#, Go, Java, PHP, Ruby, and Rust (in beta). Check what your wrapper would duplicate before writing it.